**How a Claude Code hook script learns what triggered it**

A hook script deciding how to respond needs to know which event fired and, where a tool is involved, which tool and with what input. For tool-related hooks, `tool_name` and `tool_input` answer the second question. Session details come through common fields that include `hook_event_name`, `session_id`, `cwd`, `permission_mode` and `transcript_path`. Claude Code delivers all of this to each hook as JSON on standard input (stdin).